**Q: I've been comparing Claude models by their per-token price and picking the lowest for my agent. That gives me the cheapest setup, right?**

It may not. For an agent on the Claude API, the number to compare is cost per task, not cost per token. An agent usually works over several turns, each one a separate billed request, so the total for a job depends on how many turns it takes. A model with a higher sticker price can be the cheaper option if it finishes the job in fewer turns. The Claude Cookbook guide "Cost Optimization on the Claude API" (August 9, 2026) measures cost per task for this reason, and tracks pass rate next to it so that quality doesn't slip as cost falls.